**STS hands me a token fine, yet Anthropic answers `Authentication failed`. IAM permissions problem?**

*The exchange returns `401` with `authentication_error`. I've been rereading my role policy for an hour.*

Check the recorded reason before editing policies. That `401` response from the Claude API's Workload Identity Federation exchange is opaque, and the deny reason is shown on the Claude Console's authentication history page: `https://platform.claude.com/keys/workload-identity?tab=history`.

The most common AWS-side cause is an `iss` mismatch. Your AWS account's STS issuer URL has to equal the `issuer_url` registered on your federation issuer exactly. Open **IAM > Account settings**, read the **Get Token Issuer URL** field (it has the form `https://<uuid>.tokens.sts.global.api.aws`), and compare it character by character with the registered value.